`claude-inference-aks` is an example name for the federated credential that Entra Workload Identity on Azure Kubernetes Service (AKS) places on a user-assigned managed identity for Claude API Workload Identity Federation. The credential makes the identity trust the cluster's OIDC issuer, whose URL is held in `AKS_OIDC_ISSUER`, for a single service account. The subject spells out that account's namespace and name.

```bash
az identity federated-credential create \
  --resource-group <RESOURCE_GROUP> \
  --identity-name claude-inference-identity \
  --name claude-inference-aks \
  --issuer "$AKS_OIDC_ISSUER" \
  --subject system:serviceaccount:inference:claude-inference \
  --audience api://AzureADTokenExchange
```